Lucía handles software purchasing for a mobile game studio. Several developers have asked to try a second coding agent in their JetBrains IDEs, and she needs to know whether that means a new line on the budget. For a team that already has the JetBrains AI subscription, it does not. Anthropic's case study on JetBrains states that Claude Agent is included in that subscription at no extra cost, alongside Junie, JetBrains' first-party coding agent. The case study says this unified subscription model eliminates complexity and gives developers flexibility over which agent to use. Each developer at Lucía's studio can pick Junie or Claude Agent for a given piece of work under the one subscription she already manages.